**`prompt.py` in the `shopping_agent` package**

`prompt.py` builds the shopping agent's prompt in Anthropic's anthropics/commerce-agents repository, and it does so in two parts:

```
build_static_system     cached
build_dynamic_context   fenced, per request
```

`build_static_system` produces the part that is cached. `build_dynamic_context` produces the part that is fenced and built for each request. The module belongs to `shopping-agent/core`, the code that the agent's three runtime paths share.